**Pull request thread: every Claude API failure retried in a Go batch tool**

The submitted change wrapped the Claude API Go SDK call like this:

```go
_, err := client.Messages.New(ctx, params)
if err != nil {
    // sleep, then try again
}
```

**Reviewer:** This retries a mistyped model ID just as it retries throttling. A 404 means a bad model ID or resource, and sending it again changes nothing. A 429 is the case for backing off and retrying.

**Author:** I looked for a not-found type and a rate-limit type to match on and found neither.

**Reviewer:** The Go SDK has no per-status classes. All non-2xx responses come back as one type, `*anthropic.Error`. Once `err != nil`, declare a variable of that type, unwrap into it with `errors.As`, and switch on `StatusCode`.

**Author:** Revised:

```go
_, err := client.Messages.New(ctx, params)
if err != nil {
    var apierr *anthropic.Error
    if errors.As(err, &apierr) {
        switch apierr.StatusCode {
        case 404:
            // stop the batch: fix the model ID or resource
        case 429:
            // back off and retry
        default:
            // report other API errors
        }
    }
}
```

**Reviewer:** Two gaps remain. First, `errors.As` can return false while `err` is non-nil. A transport-level failure, for example a `*url.Error` wrapping a `*net.OpError`, is not an `*anthropic.Error`, and this version drops it silently. Add an `else` to the inner `if`:

```go
    } else {
        // transport-level error: handle err directly
    }
```

Second, put a limit on the 429 retries. That status also covers a monthly spend cap, and a spend-cap 429 is not retryable.

**Author:** Both are in. The `else` branch reads only `err` and leaves `apierr` alone.